A legislative staffer preparing for a meeting wonders whether an organization known for its hotline also understands abuse carried out through technology from the lawmaking side. RAINN, the Rape, Abuse & Incest National Network, has a policy team that works on legislation like the Take It Down Act. In an interview with Anthropic about RAINN's use of Claude, CTO William Bondurant said this work gives RAINN an understanding of tech-enabled sexual abuse, abbreviated TESA, from the legislative side and not just the support side. He said that perspective shapes how the organization builds: because RAINN knows what survivors are up against, it designs its survivor-facing tools accordingly, with every channel encrypted end to end.